**`expires_in` in responses to workload authorization grants**

`expires_in` is a field of the token response that your OAuth authorization server should always include when it accepts a workload authorization grant from Claude Managed Agents. The grant is a short-lived JWT, sent by Anthropic, that identifies an agent and its organization and is exchanged for an access token to your MCP server. With `expires_in` present, Anthropic can renew the access token before it expires. A response might contain `"expires_in": 300`. Workload authorization grants are in beta, with access by request.